Kwame has four independent modules to clean up and wants exactly one worker on each, all on the same model family. He assumed he would need a configuration file to fix the headcount.

A prompt is enough. With Claude Code agent teams, an experimental feature that is disabled until `CLAUDE_CODE_EXPERIMENTAL_AGENT_TEAMS=1` is set, a lead session spawns teammates, each a separate Claude Code instance. If Kwame says nothing about numbers, Claude decides how many teammates to spawn based on the task. He can instead specify both the number and the model:

```text
Spawn 4 teammates to refactor these modules in parallel. Use Sonnet for
each teammate.
```

Agent teams use significantly more tokens than a single session, and they work best when teammates can operate independently, as they can on his four separate modules.